Among MCP primitives, only tools have an `inputSchema` in which JSON Schema extension keywords can be written. Custom header mapping depends on placing such a keyword on a property, so it works for `tools/call` requests and no others. The keyword is `x-mcp-header`, from SEP-2243, the proposal created 2026-02-04 that standardizes HTTP headers for the Streamable HTTP transport. SEP-2243 is kept as a historical record, which means protocol changes after its finalization are documented in the current specification rather than in it.